A logistics company runs Claude in Slack channels for each of its warehouses. The platform team wants Claude to keep reading the night-shift channels however quiet they get, and to open a separate thread session under each new question in the dispatch channel. Their rollout script assumes that both behaviors can be switched on everywhere.

These behaviors are reply modes in the Claude Tag API, a beta for Claude Enterprise organizations only. A reply mode controls how Claude takes part in a channel. Under `always_awake`, Claude doesn't stop reading the channel on its own, and `thread` starts a session in a thread under each new top-level message from a workspace member.

Neither mode is guaranteed, and the limits have different scopes. The `always_awake` mode might be unavailable in a given channel. The `thread` mode might be unavailable to the whole organization. The script should allow for a refusal in both cases.